`gateway` is one of the values of `inference.provider` on a self-hosted Claude Managed Agents server, and it routes model calls through a model gateway that you run. Choosing it makes four settings mandatory, and none of them has a default: `inference.gateway.url`, `inference.gateway.format`, `inference.gateway.model_map`, and `inference.credentials.supplier`. The model gateway settings apply under this provider alone.

```yaml
inference:
  provider: gateway
  gateway:
    url: https://models.example.com/claude
    format: anthropic-messages
    model_map:
      "<agent-model-id>": "<gateway-model-id>"
  credentials:
    supplier: env
    env:
      var: MODEL_GATEWAY_KEY
```